# Worked example: one log line per tool result

A developer using the TypeScript Agent SDK wants a compact run log. During one run, Claude finds files, writes one, fetches a page and stops a background task. Each tool has its own result type, so each gets its own formatter.

```typescript
const logGlob = (o: GlobOutput) =>
  `Glob: ${o.numFiles} files in ${o.durationMs} ms${o.truncated ? " (truncated)" : ""}`;

const logWrite = (o: FileWriteOutput) =>
  `Write: ${o.type} ${o.filePath}` +
  (o.gitDiff ? ` +${o.gitDiff.additions} -${o.gitDiff.deletions}` : "");

const logFetch = (o: WebFetchOutput) =>
  `WebFetch: ${o.code} ${o.codeText} ${o.url} (${o.bytes} bytes)`;

const logStop = (o: TaskStopOutput) =>
  `TaskStop: ${o.task_type} ${o.task_id}: ${o.message}`;
```

**`Glob`.** `numFiles`, `durationMs` and `truncated` are always present, as is `filenames`, the matching paths sorted by modification time. The formatter skips the optional `stoppedByMessage`, `totalMatches` and `countIsComplete`.

**`Write`.** `type` prints as `create` or `update`. Because `gitDiff` is optional, the code guards it before reading `additions` and `deletions`; the object also has `filename`, `status` (`"modified"` or `"added"`), `changes`, `patch` and an optional `repository`. A fuller log could use `content`, `originalFile` (string or null), the optional `userModified` flag, or the `structuredPatch` hunks with their `oldStart`, `oldLines`, `newStart`, `newLines` and `lines`.

**`WebFetch`.** The HTTP status comes from `code` and `codeText`. The fetched content itself is in `result`, which the one-line log leaves out along with `durationMs` and the optional `artifactRead` object.

**`TaskStop`.** The result confirms that a background task was stopped. It holds `message`, `task_id` and `task_type`, plus a `command` that may be absent.